Stale-code-set errors in diagnosis coding come mainly from unverified recall, according to the README of one skill in the Claude for Healthcare plugin. For that reason the skill does not fall back on remembered codes when its lookup tools are missing. Should the ICD-10 Codes connector be unavailable, work halts and a request for the connector is made. That is how the ICD-10-CM Coding Skill is written to behave.